**Are calls from the Rust client unversioned? I never picked an API version anywhere in my code.**

They are versioned. Every request to the Claude API uses an API version, and the Anthropic Rust SDK sends one for you. The documented release of the SDK (the `anthropic` crate, which is in beta) sends `2026-10-21`. That is why a plain call like this one contains no version string:

```rust
let client = Client::from_env()?;
let message = client.messages().create(params).await?;
```

The date is the Claude API version, which is separate from the crate's own version number; the crate's number follows SemVer as Cargo defines it. The value `2026-10-21` is stated for this particular release of the SDK, so read it as a fact about that release.